`tool_removal` is the block that withdraws a tool partway through a Claude API conversation while keeping preserved thinking intact. The tool's definition stays in the `tools` array, because deleting it would change the conversation that earlier `thinking` blocks were signed against and fail the prefix check. Should a call to the withdrawn tool still arrive, the harness returns an ordinary "not available" error. `tool_removal` comes with mid-conversation `role: "system"` messages, so it is not accepted on models lacking them, such as Claude Sonnet 5.